Leaving out the beta header when you attach your bucket to a workspace, or detach it, produces an invalid-field error from the Admin API. This concerns customer-owned storage (External Storage) under Enterprise Frontier Safeguards, which is in beta. The error reports that `inference_data_privacy` isn't a valid field, so the first step is to add the beta header. Should the same error persist with the header sent and your organization's access to Enterprise Frontier Safeguards granted, your Anthropic account team is the place to take it.